A reader who has never seen the answer key cannot talk itself into the intended answer, which makes it useful for testing a math item. To get such a reader, Claude is told to give a subagent, if one is available, nothing but the student handout (no key, no guide, no context) and have it answer every item while listing all the choices it could defend. This step belongs to the verification instructions of k12-check-for-understanding, a skill in Anthropic's GitHub repository anthropics/k12-teacher-skills.